Two marketers at a skincare brand look after thousands of customer records and campaign results in Klaviyo, and they never get through them all. Klaviyo described this gap in its testimonial in Anthropic's article "Building commerce agents with Claude," saying that every brand on Klaviyo "sits on more customer data and decisions than any team could act on by hand." Klaviyo's claim is that Claude closes the gap by turning consumer preferences and performance data into the insights, campaigns and personalization that drive revenue. The company gave this as its reason for continuing to build with Anthropic: agents do complex analysis, design and decision making, and businesses can focus on delighting customers. Klaviyo also said that commerce and strong customer experiences require personalization.